**Response of Archive a Vault**

Archive a Vault, the beta Claude API endpoint `POST /v1/vaults/{vault_id}/archive`, answers a successful call with status 200 and a `BetaManagedAgentsVault` object. That object describes a vault, which stores credentials for use by agents during sessions. The example response has seven fields:

```json
{
  "id": "vlt_011CZkZDLs7fYzm1hXNPeRjv",
  "archived_at": null,
  "created_at": "2026-03-15T10:00:00Z",
  "display_name": "Example vault",
  "metadata": {
    "environment": "production"
  },
  "type": "vault",
  "updated_at": "2026-03-15T10:00:00Z"
}
```